A document index is the number in a Claude API citation that identifies which document supports a claim. It counts from 0 across the list of all documents in your original request, so the first document is 0 and the second is 1. When the cited document is a custom content document, one made of content blocks you supplied, the citation's block range refers to positions in the original content list you provided.